A retailer decided that staff may choose between its cloud provider and Claude Enterprise when they start Claude Desktop, so the administrator kept the cloud provider keys in the policy. Store planners now report that the welcome screen gives them no way to reach Claude Enterprise, and their work can't migrate.

The link they're missing is **Or sign in with Claude.ai**. Claude Desktop leaves it out when `disableDeploymentModeChooser` is still set or when `deploymentMode` is `3p`.

The administrator removes both keys from the policy or profile. The retailer also delivers settings from a bootstrap server, so he takes `disableDeploymentModeChooser` out of what that server returns as well. With the chooser key gone from both places and `deploymentMode` unset, the welcome screen offers the link, and each user's work migrates when they sign in to Claude Enterprise on the same computer.